**Q: Our gateway wants an extra header holding a short-lived token. How do I get Claude Code to generate it dynamically?**

Use the `customHeadersHelper` setting, which requires Claude Code v2.1.341 or later. It points to a command of yours that produces HTTP headers, and it exists for this case: a gateway that needs a short-lived token in an additional header.

Your command must print a JSON object whose values are strings, for example:

```json
{"X-Workspace-Token": "abc123"}
```

One exception matters. Sessions that get their provider from Claude Desktop's configuration or from the Enterprise Admin Console ignore `customHeadersHelper`, so the command has no effect in those sessions.